**Four counts at the top of a deck check**

Four numbers open the report that Anthropic's ib-check-deck skill defines for a checked presentation. One is the total of all issues. The other three break that down by severity: Critical, labeled as number mismatches and factual errors; Important, labeled as narrative-data alignment and language; and Minor, labeled as formatting. One line of the template reads:

```markdown
- Critical: X (number mismatches, factual errors)
```

These lines form the Summary section of the Deck Check Report template in the Pitch Agent plugin of anthropics/financial-services.